Every result that your code returns to the Claude Messages API has to point at the call it answers. A call like this one in `response.content` tells you what to run through `name` and `input`:

```json
{"type": "tool_use", "id": "toolu_123", "name": "calculator",
 "input": {"operation": "add", "a": 1234, "b": 5678}}
```

The answer copies the call's `id` into `tool_use_id`:

```json
{"type": "tool_result", "tool_use_id": "toolu_123", "content": "6912"}
```

One exception affects where to look: with Resumable Messages (beta) enabled, earlier responses in the same turn can hold the `tool_use` blocks.